**Q: I keep my app's backend on Supabase. Is there a way to work on it from Claude instead of switching tools?**

Yes. The Claude marketplace lists a Supabase connector, which lets you manage Supabase projects directly through Claude. Its short description is "Manage databases, authentication, and storage," and those three areas sum up its scope. The listing has an "Add to Claude" button. The connector gives Claude a set of named tools, such as `list_projects` and `execute_sql`, so that you can ask for work on a Supabase project in the conversation itself.